Marta, a backend developer new to Claude Code, keeps a cheat sheet of tool names beside her keyboard and begins every request with something like "use Read on this file, then use Edit." The habit slows her down, and she wonders whether it is required.

It isn't. In Claude Code, Claude for the most part decides by itself when to use its built-in tools, such as `Read`, `Edit` and `Bash`. Marta can simply write "fix the date parsing bug in the invoice module" and let Claude choose.

Her cheat sheet becomes useful when she configures Claude Code. Tool names are referenced directly when defining permissions and other configuration: in `permissions.allow` and `permissions.deny` in settings, in the `/permissions` interface, in the `--allowedTools` and `--disallowedTools` CLI flags, in subagent tool lists and in hook matchers. In those places the names are exact strings.